For a year, a biotech startup founder has watched his team refine side assays while the one experiment that could end the company's lead program stays unscheduled. The Risk Assessment and Assumption Analysis skill in Anthropic's Bio-Research plugin describes this habit. It says the human tendency is to stay in a safe local space, work laterally and put off facing existential risks, "like an ostrich burying its head in the sand." The skill gives two warnings that the founder can check his program against. A project with a high-risk assumption that won't read out for more than 2 years is problematic. A project that requires multiple miracles to succeed should be avoided or refined. The skill's stated purpose here is to help users face risk head-on.